Priya builds a market-research agent on the Claude API and has three complaints. The conversation grows too long, old downloaded reports take up space, and each morning the agent starts with no knowledge of yesterday's work. She assumes that one fix covers all three.

Each complaint has its own feature. Compaction compresses the whole context window into a summary when it grows too large; the summary is lossy by design. Tool-result clearing drops stale, re-fetchable data inside the window, such as those reports, and keeps the record that the call happened. Memory moves information out of the window so that it survives across sessions, in storage that Priya implements.

On the API, compaction is `compact_20260112` (beta header `compact-2026-01-12`), clearing is `clear_tool_uses_20250919` (beta header `context-management-2025-06-27`), and the memory tool is `memory_20250818`, which needs no beta header. The three-way split is a rough mental model for setting priorities.